**How does a self-hosted Claude Managed Agents server know which Microsoft Foundry deployment to call? I never told it a deployment name.**

It uses the model ID as that name. Requests to Microsoft Foundry name a deployment, and a self-hosted Claude Managed Agents server fills in the model ID, so a deployment called `claude-opus-5-6` needs no extra configuration. When a deployment is named something else, add a mapping from the Claude API ID to the deployment name under `inference.model_id_overrides`:

```yaml
inference:
  provider: foundry
  foundry:
    resource: my-resource
  model_id_overrides:
    claude-opus-5-6: team-a-opus
```

Here, calls for `claude-opus-5-6` go to the deployment `team-a-opus`. That deployment has to be the same model, since the server builds each request for the model that the agent names.